`_handle_api_error` turns exceptions into error strings in the complete example server of Anthropic's mcp-builder Python guide (`anthropics/skills`). The example tool wraps its body in `try`/`except Exception as e` and returns `_handle_api_error(e)`. HTTP 404, 403, 429 and timeouts get specific messages, other HTTP errors report their status code, and anything else reports the exception's type name.

```python
def _handle_api_error(e: Exception) -> str:
    '''Consistent error formatting across all tools.'''
    if isinstance(e, httpx.HTTPStatusError):
        if e.response.status_code == 404:
            return "Error: Resource not found. Please check the ID is correct."
        elif e.response.status_code == 403:
            return "Error: Permission denied. You don't have access to this resource."
        elif e.response.status_code == 429:
            return "Error: Rate limit exceeded. Please wait before making more requests."
        return f"Error: API request failed with status {e.response.status_code}"
    elif isinstance(e, httpx.TimeoutException):
        return "Error: Request timed out. Please try again."
    return f"Error: Unexpected error occurred: {type(e).__name__}"
```